**Connecting personality insights to Claude without API keys**

No API keys need to be managed to bring colleagues' personality insights into Claude through this integration, because the connection is made with a secure browser sign-in (OAuth). One prerequisite applies: the user must hold a Cloverleaf account in which assessments have been completed. These are the setup conditions for the Cloverleaf integration in the Claude marketplace, whose listing describes the connection step as taking seconds.